**We set `OTEL_LOG_USER_PROMPTS=1` for Claude Code, yet in our log store `prompt` shows up as an object containing `id`, with no prompt string. What's going on?**

Your backend likely stores dotted attribute names as nested objects. The `claude_code.user_prompt` event has both a `prompt` attribute (the text) and a `prompt.id` attribute (the correlation ID). Such a backend interprets `prompt.id` as a field `id` inside an object called `prompt`, and the prompt string can be lost in the collision.

Query `prompt_text` instead. It holds the same value as `prompt` and requires Claude Code v2.1.287 or later. It doesn't bypass redaction: `prompt_text` sits behind the same `OTEL_LOG_USER_PROMPTS` gate, so it stays redacted unless that variable is set to `1`.